**Q: We're building a desktop host app with MCP support, and our designer keeps asking what the resource picker is supposed to look like. Does the protocol prescribe one? Do we even need a picker?**

The Model Context Protocol (MCP) prescribes no interface. Resources, the data that servers share as context for language models, are designed to be application-driven in the 2026-07-28 specification: your host application decides how to incorporate them, based on its own needs.

A picker is one option among several. You could show resources in a tree or list view for explicit selection, let users search and filter what is available, or include context automatically based on heuristics or the AI model's selection. These are examples only, and any interface pattern that suits your app is allowed.